If Terraform owns both a Claude API workspace and the Managed Agents resources that live in it, split the work in two. Apply one configuration to create the workspace together with a Workload Identity Federation rule for it. Then run a separate configuration, authenticated for that workspace, to manage the Managed Agents resources. To have Anthropic's Terraform provider halt whenever that credential points at a different workspace, put `workspace_id` in the provider block of this second configuration.